**Routing each streamed event to the right branch in Ruby**

One Claude Managed Agents (beta) stream mixes agent text, tool calls, status changes and errors, so a handler has to sort them by kind. Ruby pattern matching does this well, provided the patterns are Symbols with a leading colon and everything unlisted lands in `else`. Alternatives can share a branch through `|`. The attribute being matched is `event.type`, which the Ruby SDK returns as a Symbol rather than a String.

```ruby
case event.type
in :"agent.message"            # Symbol, not "agent.message"
  event.content.each { |block| print block.text }
in :"agent.tool_use" | :"agent.mcp_tool_use"
  puts "\n[Using tool: #{event.name}]"
else
  # other types are ignored
end
```